**Q: Checking my notes on Claude service partners: Capgemini has 420,000 staff in more than 50 countries, correct?**

Correct, by Capgemini's own description. Its listing on the Claude marketplace's Service partners page, where it is a Global Premier partner, cites "420,000 team members in 50+ countries" and nearly 60 years' heritage. Capgemini calls itself an AI-powered global business and technology transformation partner. It says it delivers end-to-end services across five areas: strategy, technology, design, engineering and operations. The Service partners page is the directory of certified experts that organizations can bring in to roll out Claude.